Hana wrote a Go helper that prints listings from her university lab's Anthropic organization. It compiled for three kinds of record, and then failed with a type mismatch on the list of people asked to join.

The cause is that the Anthropic Go SDK uses two page types across these beta services. `client.Beta.Organization.Invites.List` calls GET /v1/organizations/invites and returns `*pagination.Page[anthropic.BetaOrganizationInvite]`. The `List` methods of `ServiceAccounts`, `ServiceAccounts.Workspaces` and `ExternalStorage`, all under `client.Beta.Organization`, return `*pagination.PageCursor` instead. A helper written for `PageCursor` therefore does not match the invite listing.

```go
var query anthropic.BetaOrganizationInviteListParams
var page *pagination.Page[anthropic.BetaOrganizationInvite]
page, err = client.Beta.Organization.Invites.List(ctx, query)
```

Here `client` is the SDK client, `ctx` is a `context.Context` and `err` is an `error`. Hana needs a separate code path that accepts `pagination.Page` for invites.